**Q: Could I count KMS events in CloudTrail to tally how many Claude requests our workspace handled? We use our own key with Enterprise Frontier Safeguards.**

That count won't match. With a customer-managed key (your own key in AWS KMS) on an Enterprise Frontier Safeguards workspace on Claude Platform on AWS, CloudTrail shows `Encrypt` or `Decrypt` calls on the key once the key takes effect. It does not show one call for each request, so the events can't serve as a request tally.

Use those logs to see who reaches your key. Every call from outside your team should show `aws-external-anthropic.amazonaws.com` in `userIdentity.invokedBy`, and another caller should be reported to your Anthropic account team. Enterprise Frontier Safeguards is in beta.